**Shell completion for `mcp-inspector`**

Users of bash, zsh or fish can have their shell complete `mcp-inspector` commands, because the MCP Inspector CLI generates its own completion script. Producing the script involves no server connection: the CLI prints it and exits. After an upgrade, generate it again, since that is how newly added flags get picked up. The flag is `--completion`, followed by the shell's name.

```bash
# Print the script for zsh
mcp-inspector --cli --completion zsh

# Load it in bash
source <(mcp-inspector --cli --completion bash)
```